**Q: After a mid-answer refusal I can either start fresh on the second model or hand it what Claude already wrote. Which is the better deal, and is there a catch?**

Anthropic's advice for fallback credit (Claude Platform beta, `fallback-credit-2026-07-01`) is to continue when you can. Include the refused request's partial response in the retry and the fallback model generates only the part of the answer that's missing. Server tools that had already finished aren't charged a second time either.

The catch is on the input side. The partial response you send back is billed as normal input. The credit's lower cache read rate applies only to tokens that the refused request read from its cache, and the partial text isn't among them.